**A Bedrock region is set, yet other credentials win**

Setting `ANTHROPIC_BEDROCK_REGION` does not guarantee that the Claude Platform CLI, `ant`, uses Amazon Bedrock. Six kinds of configuration come ahead of it: an `ANTHROPIC_API_KEY`, an auth token, a profile chosen with `--profile`, settings for Google Cloud, settings for Claude Platform on AWS, and settings for Microsoft Foundry. When any of these is present, it is used in place of Bedrock. To find out which one is active, run `ant auth status`.